**Q: I'm new to building with Claude on Amazon Bedrock. What sorts of apps actually get something out of prompt caching?**

Typical examples are chatbots, document analysis tools, and any system that maintains conversation context. Prompt caching lets Claude reuse the preprocessing work from an earlier request when the same content arrives again, and these apps tend to make multiple requests with overlapping content in a short time. A chatbot's follow-up request includes the earlier messages. A document analysis tool may send the same document with each new question. In both cases, the follow-up requests can read from the cache, which makes them cheaper and faster to execute.